**Where to find the official React SDK for the Zoom Video SDK**

A developer who wants the official home of hooks such as `useSession` and components such as `VideoPlayerComponent` can look on GitHub. These belong to the `@zoom/videosdk-react` package, which works alongside the core `@zoom/videosdk`. The Zoom plugin for Claude, stored at partner-built/zoom-plugin in anthropics/knowledge-work-plugins, names the package's official repository in its React hooks reference as `zoom/videosdk-react`.